# Lab exercise: an Agent Skills export job with the Claude API in Java

**Goal.** Write a job with the Anthropic Java SDK that runs an Agent Skill for one user profile and saves the file that it produces. All parts are non-beta, so use `client.messages()`.

**Task 1: attach the profile.** Get an id from `client.userProfiles()`, whose methods are `create(...)`, `retrieve(id)` and `list()`. Hand it to `.userProfileId(id)` while building `MessageCreateParams`.

**Task 2: choose the types.** Agent Skills needs `ContainerParams`, `SkillParams` and `CodeExecutionTool20260521`. Autocomplete may also offer `CodeExecutionTool20260120`, which is the class paired with programmatic tool calling.

**Task 3: log tool arguments.** For each `ToolUseBlock` or `ServerToolUseBlock` in the response, print the arguments of the call. Neither class defines `.input()`, so use the underscore method:

```java
toolBlock._input().convert(Map.class)
```

For a typed result, pass `MyInput.class`, provided that `MyInput` is a record or has fields annotated with `@JsonProperty`.

**Task 4: collect file ids.** Walk down from each response block in this order, where `r` is the tool result reached in the first step:

1. `block.bashCodeExecutionToolResult()`
2. `r.content().bashCodeExecutionResultBlock()`
3. `.content()`, whose entries each have `.fileId()`

Inspect `block.codeExecutionToolResult()` as well.

**Task 5: download the output.**

```java
client.files().download(fileId)
```

**Grading.** A submission loses a point for each of these: calling `.input()` on a non-beta block, using the `20260120` class for the Skill, or skipping the `codeExecutionToolResult()` check.